A `tool_result` block returns the output of a client tool, one that your code runs, to the Claude API. When a turn mixes server tools (run by the API) with client tools, the user message that answers the client calls may contain these blocks and no other content:

```json
{
  "role": "user",
  "content": [
    {
      "type": "tool_result",
      "tool_use_id": "toolu_01PjgRJLbXrXEMZwDNYLnBqk",
      "content": "Linux demo-host 6.8.0-52-generic x86_64 GNU/Linux"
    }
  ]
}
```

Further input for Claude belongs in its own user message after the turn completes.